**Q: My firm has an Ex Parte Enterprise account. So I can add the Ex Parte connector to Claude and read everything, correct?**

Not quite. The Enterprise account is the right starting point, since the Ex Parte connector for Claude is used with one, but further conditions come with it. First, MCP must be enabled for your account. Second, record permissions and document availability apply, which means what you can reach through Claude depends on the records you are permitted to see and on whether a given document is available. Before relying on the connector for U.S. patent-litigation research, confirm that MCP is enabled on your Ex Parte Enterprise account, and expect those permission and availability limits to hold inside Claude.